**Q: Am I right that the k12-lesson-plan-creation skill always checks with the teacher after handing over materials, even when nothing went wrong?**

That's right. On every output turn, Anthropic's skill has Claude ask whether the teacher is satisfied with every artifact produced or wants changes, and it adds the instruction "Do not skip the ask." The question covers the whole set of documents. The skill's example reads: "Take a look at the lesson plan, student materials, and observation template — anything you'd like me to adjust?" This ask sits in the single closing message, after any offer to print classroom equipment and before the list of iteration options.